Priya runs IT for a web agency. She deployed a fixed list of company-approved tool servers to every laptop, and the next morning the front-end team reported that Claude Code's Chrome integration no longer worked in their terminals.

The cause is the `managed-mcp.json` file she deployed, which takes control of the MCP servers that connect Claude Code to external tools. By default it also blocks the built-in Claude in Chrome server in terminal sessions. The Boolean setting `allowClaudeInChromeWithManagedMcp` defaults to `false`; setting it to `true` lets Claude in Chrome run alongside her file:

```json
{
  "allowClaudeInChromeWithManagedMcp": true
}
```

Priya places this in the device's own managed settings, such as the system `managed-settings.json`. The key requires Claude Code v2.1.282 or later. A `deniedMcpServers` entry for `claude-in-chrome` would still block the server in terminal sessions.